An appellate lawyer, Gabriel, plans to use a newly added tool that cites cases, and he wants to avoid getting back a draft with warnings attached to every authority. The cold-start-interview skill of the legal-builder-hub plugin (Anthropic's anthropics/claude-for-legal repository) tells Claude to raise this at the end of setup. The advice is to connect a research tool before the first installed skill that cites authority, if one of the installed plugins needs it. Without one, skills will flag every citation as unverified.

How Gabriel connects it depends on where he works. In Cowork, he goes to Settings → Connectors. In Claude Code, he authorizes the tool when a skill prompts him.